# Troubleshooting: a new encryption key is not the one a region is using

**Applies to:** the customer-managed encryption key (`cmek`) control for Claude on Google Cloud's Agent Platform, read through the Claude API's beta endpoint Get Google-Managed Project Data Controls.

**Symptom:** a key was set for a region, yet the region's entry under `cmek.status` shows a different ID, or `null`, in `effective_external_key_id`.

**What the field means:** `effective_external_key_id` is the External Key (`ekey_...`) that the region applies right now. As long as a replacement key is `pending` or `failed`, the previous key's ID appears there. A `null` says that the region applies no key at all.

**Diagnosis:** look at the region's status `type`, which has five possible values.

- `not_configured`: no key is set for this region.
- `pending`: the region is still validating the configured key, or the key has passed and the region has not yet started to apply it. If the latest validation attempt failed, `error` gives the reason; it is `null` when no attempt has failed.
- `active`: the configured key passed validation and the region applies it.
- `failed`: the region gave up retrying validation before the key passed. Its `error` string explains why the region cannot use the key.
- `suspended`: Anthropic has withdrawn or paused its approval of customer-managed keys for this project, so the region does not apply the control.

**Fix for `failed`:** send the region a key again, which restarts validation. Generating a new key is unnecessary, because resending the same key is allowed.